Two teammates at a board-game café are comparing notes on their C# rules-explainer bot. Both say they used "the `Anthropic` package" from NuGet, yet one has version 3 installed and the other version 10, and they suspect that they are describing different libraries.

They are right. On NuGet, the name `Anthropic` has covered two separate C# SDKs. Releases numbered 3.X and below were the tryAGI SDK, built by the community. From version 10 onward, the package is Anthropic's official C# SDK for the Claude API.

The community client still exists under a new name, `tryAGI.Anthropic`. If the teammate on version 3 needs to keep that client, he changes the project's package reference from `Anthropic` to `tryAGI.Anthropic`. If the café wants the official SDK, it uses `Anthropic` at version 10 or later.